A report that depends on asynchronously processed Claude API requests should be scheduled around the worst case, which is 24 hours of processing. The usual case is much quicker, since the majority of submissions finish inside 1 hour. These timings belong to the Message Batches API, the feature behind `POST /v1/messages/batches` that runs groups of Messages API requests at 50% of standard prices.